An office manager at a print-on-demand shop wants to resubmit tonight. The shop applied to Anthropic through the vendor of its Claude-based order-support tool, the answer wasn't the one it hoped for, and he figures a quick second try can't hurt.

The next step depends on what the page says. In the Verification Portal, Anthropic's site for applying to programs, the status **Not eligible yet** on an Enterprise Frontier Safeguards (beta) application means that Anthropic didn't approve it or that the approval ended. Two routes lead on from there:

- If the page states when the company can apply again, the company waits until then and clicks **Apply again**.
- If the page gives no such time, the company clicks **Contact support**.

He should read the page for a reapplication time before doing anything else. Anthropic's review of an application can take several weeks.